On budget, the marketing-campaigns skill in anthropics/commerce-agents tells Claude to treat the total campaign budget as fixed unless the operator says otherwise. A recommendation to put more behind one campaign therefore names the campaign that gets less. The skill also requires that a reallocation rest on a measured difference in return and that it be worded as an expectation.